Planning a data-cleanup agent for a school's library catalog, a developer faces a blank list. He could define thirty narrow tools for the Claude API up front, or hand Claude a shell and see what it does. He does not yet know which operations the job will involve.

The rule of thumb for an agent's tool surface, the set of tools Claude can call, is to start with bash for breadth. A bash tool lets Claude perform almost any action. An action is then promoted to a dedicated tool, one with its own typed arguments, when the developer's harness code needs to gate, render, audit or parallelize it.

For the catalog, deleting records may need a librarian's confirmation (gate), a choice between duplicate entries may need a dialog (render), edits may need a log (audit), and read-only searches may run together (parallelize). Everything else can stay in bash.